Publishers using a manuscript-editing suite pay for full-book edits themselves, but the vendor promised free re-runs whenever an edit disappoints. The developer considers unlinking and relinking a publisher's account around each free re-run.

No such switching is needed. With Linked billing on Claude Platform (beta), the payer is chosen on each Claude API request, while the publisher's user profile ID stays in the `anthropic-user-profile-id` header either way.

- **The customer pays:** `billing_policy` is `{"type": "billing_policy", "bill_to": "user_profile"}`.
- **The vendor pays:** `billing_policy` is left out, or its `bill_to` is `"self"`.

Any request that sends `billing_policy` needs the `user-profiles-billing-2026-10-01` beta header.

One exception removes the choice. An organization that Anthropic has limited to billing customers must bill the customer, and the Claude API refuses its self-paid requests with `linked_billing_required`. Free re-runs wouldn't be possible for such a vendor.